**Who actually reads `deny_reason`? Anthropic, our admins, or somebody else?**

The person whose request was blocked. With Inference hooks (available only to Claude Enterprise organizations), when your AI security server denies a request, the `deny_reason` text it returns is what that end user sees.

Length is capped: the text is truncated at 500 characters, so the user never sees anything past that point. Put the instruction the user needs at the start and keep the whole message within the limit. Write for someone who knows nothing about your scanner, and say what to change in the request. Detail meant for your own team fits better in your verdict records, stored with the `reference_id` that also appears on the `inference_hooks_request_denied` activity in the Activity Feed.